In the privilege-log-review skill, part of the litigation-legal plugin in Anthropic's claude-for-legal repository, the ❌ mark goes on entries assessed as confidently not privileged. The skill tells Claude not to strip a privilege designation from the log based on its own assessment. A ❌ is a recommendation recorded for the attorney, not an action taken against the log, so the designation stays until the attorney removes it.